**Q: People keep typing dates in all sorts of ways when they run my MCP prompt. Where should I tell them the format I want?**

Put it in the docstring. In the MCP Python SDK, the docstring of a function decorated with `@mcp.prompt()` becomes the prompt's description, and Claude Code shows it next to the prompt in the list that opens when you type `/`. It should say how to write each argument value:

```python
@mcp.prompt()
def book_team_meeting(day: str) -> str:
    """Book the team meeting. Give the day as a date like 2027-03-01."""
    return f"Find an available room for eight people at 9:00 a.m. on {day}."
```

The sample value `2027-03-01` also steers people toward input without spaces, which matters because Claude Code splits typed arguments at each space unless they are quoted.